**Q: I just installed Anthropic's Small Business plugin. How does its email skill decide what to do with my inbox?**

The inbox-manager skill in the Small Business plugin, published in Anthropic's knowledge-work-plugins GitHub repository, includes a triage rules reference (`triage_rules.md`) that sorts a business owner's email into three buckets. "Needs you" is for items the owner has to act on personally. "Drafted" holds messages with a reply already written and waiting for approval. "Handled" collects routine mail such as receipts and newsletters. The three buckets are not treated as equally important. In the words of the rules, "The whole value of this skill is that the first bucket is short and correct."